Azure Marketplace billing handles payment for Claude in Microsoft Foundry. Usage is counted in Claude Consumption Units (CCUs), and the meter records it hourly. The resulting charges appear on your Azure bill, invoiced monthly in arrears, and you manage these costs through your Azure subscription.